**Which existing systems does Major connect to, and where do the credentials sit?**

Major, the Claude-powered enterprise app builder on the Claude Marketplace, connects to tools a company already has. Its listing names four kinds, the CRM (customer relationship management system), chat, the data warehouse, and the database, and adds "other tools" to the end of that list. The credentials for these connections are kept server-side. The listing groups all of this under the heading "Use the systems you already have".